The Wix plugin for Claude is used for development through ordinary requests. A user asks Claude to build features for their Wix CLI (command-line interface) app, and the plugin's orchestrator skill activates automatically. The orchestrator is the skill that determines the right extension type, spawns implementation sub-agents and validates the result. One prompt suggested in the Claude marketplace listing is "Create a dashboard page for managing customer orders".